**Testing a code-review agent on a local polling worker**

*My sessions attach a Git repository. I plan to try the agent with `ant beta:worker poll` on my own machine, against our self-hosted Claude Managed Agents server. If the checkout doesn't happen, I'll see an error, right?*

You won't. That local worker doesn't clone a session's repositories at all. The session runs without them, and your client gets no error, so a review agent would be working without the code you attached.

This worker has two more limits: it holds the environment key, and it runs every session's tools in one process. It suits a local experiment and nothing beyond that. For anything else, start one container for each session and run `ant beta:worker run` in it.